**Q: I've heard I should put quotes around every variable in my Claude Code hook scripts, and that this is about security, not only style. Is that right?**

Yes. The hook-development skill, part of the plugin-dev plugin in the anthropics/claude-plugins-official repository, lists this under its security best practices. Hooks are scripts that run in response to Claude Code events, and command hooks execute bash commands. The skill advises quoting all bash variables in those scripts and labels unquoted variables an injection risk:

```bash
# GOOD: Quoted
echo "$file_path"
cd "$CLAUDE_PROJECT_DIR"

# BAD: Unquoted (injection risk)
echo $file_path
cd $CLAUDE_PROJECT_DIR
```

The two examples cover a script's own variable (`$file_path`) and an environment variable available to command hooks (`$CLAUDE_PROJECT_DIR`, the project root path). Both get double quotes.